`maxResumes` and `shouldResume` are the limits accepted by `betaAutoResumeMiddleware`, the Anthropic TypeScript SDK middleware that resumes turns which stop early. Pass one of them or both, as in `betaAutoResumeMiddleware({ maxResumes: 3 })`. When a turn reaches a limit, you get the turn as it is at that point. The same limits govern a message thread (beta, a conversation kept on the server) when it resumes its turns. A tool runner, the loop started by `toolRunner()`, stops at a turn that reaches them.